The Sales plugin for Claude Cowork is a package of skills for account research, call prep, pipeline review and account health. It ships with /pipeline-review and other customer success skills, which come already structured to weigh usage, tickets and sentiment into one call on an account. For account tracking the plugin is optional. If an admin manages plugins and Sales isn't available yet, skip it and use a plain prompt in Cowork, which works without it.